**Q: My MCP server adds tools at runtime. Should I just broadcast the change to every connected client?**

No, not to every client. In the Model Context Protocol (MCP) specification version 2026-07-28, the notification goes to clients that asked for it. If your server declared `listChanged` in its `tools` capability, which signals that it will announce changes to its tool list, then whenever the set of available tools changes it SHOULD send a `notifications/tools/list_changed` notification. The recipients are the clients that have opened a `subscriptions/listen` stream with `toolsListChanged: true`.

The capability declaration looks like this:

```json
{
  "capabilities": {
    "tools": {
      "listChanged": true
    }
  }
}
```